**Comparison: accessibility audit and research synthesis in the Design plugin**

The Claude Marketplace on claude.com lists a plugin named Design, which, according to its listing, is meant to speed up design workflows from exploration through to pixel-perfect specs. Two of its example uses are both analytical, yet they begin from different material and aim at different results.

| | Accessibility Audit | Research Synthesis |
|---|---|---|
| Example prompt | "Audit this page design for WCAG 2.1 AA compliance issues" | "Synthesize findings from our last 5 user interviews into actionable insights" |
| Starting material | One page design | Findings from the last 5 user interviews |
| Action requested | Audit | Synthesize |
| Result requested | Compliance issues | Actionable insights |
| Named standard | WCAG 2.1 AA | None in the prompt |

An accessibility audit examines a design that already exists. In the example prompt, the benchmark is explicit: WCAG 2.1 AA, an accessibility standard identified by its version, 2.1, and its level, AA. The request is to find where the page design has compliance issues under that benchmark.

Research synthesis combines findings from several pieces of research into conclusions. Its example prompt involves no design artifact at all. The input comes from five interviews with users, and the prompt specifies that the resulting insights should be actionable, meaning that a team can act on them.